A two-sentence answer flagged as cut off makes no sense to the developer of a museum's internal research archive. Claude had searched the web in that session and replied briefly, yet the viewer shows a "shortened" badge on the reply.

The badge comes from reading `truncated` as "too long". In a Compliance API transcript of a local session, which Claude Enterprise organizations retrieve for sessions run on users' machines, citation metadata on `text` blocks is omitted. That includes the source citations on an answer drawing on web search results. The text itself is returned, and the block carries `truncated` set to `true`.

The archive should use a broader label, such as "some content omitted", since the flag can mean that citations were removed. It also can't render footnote links from citation data, because the messages endpoint doesn't supply it. The web search call's query remains available in its `input`.